Measuring a play's impact on deals in Common Room first requires finding the right segment, because a play is represented as one. Segments often have almost identical names, so the choice should be put to the user or disclosed in the answer. The Common Room plugin's roi-attribution skill gives this guidance along with the lookup itself: a `like` match via `stringFilter` on `segmentName`, run through `list_objects` for objectType `Segment`.